Code that reads a status from every session returned by Anthropic's Compliance API has to account for local sessions, which have no `status` field. Status belongs to remote session metadata, which the list endpoint returns together with `scheduled_task_id`, `product_surface`, owner, organization, and timestamps. Workspace, `created_at`, `updated_at`, `product_surface`, organization, and an owner given by `user.id` and email address make up local session metadata, available from both the list and retrieve endpoints.